An IT administrator at a university inherits a help-desk tool that runs Zoom diagnostics. She is writing a configuration template for colleagues and wants to know which settings exist and which are mandatory.

For Zoom's Probe SDK, the diagnostics toolkit, the probe-sdk skill reference in the partner-built Zoom plugin for Claude (anthropics/knowledge-work-plugins on GitHub) lists five optional keys for the `.env` environment file:

```bash
PROBE_JS_URL=
PROBE_WASM_URL=
PROBE_DOMAIN=
PROBE_DURATION_MS=
PROBE_CONNECT_TIMEOUT_MS=
```

The first two override the URLs of the runtime JS and the runtime WASM (WebAssembly) loader. `PROBE_DOMAIN` sets the domain that probes target, and the last two set the probe duration and connect timeout in milliseconds. All five are app-level conventions. The SDK itself requires no `.env` keys, so she marks every line in her template as optional.